**When a skill's full instructions load**

A Claude skill's complete instructions and guidance enter context conditionally: they load once Claude thinks the skill is relevant to the task at hand. Anthropic's guide to building skills places this material in the body of the `SKILL.md` file. In the three-level system named progressive disclosure, that body is level two, between the always-loaded YAML frontmatter and the linked files that Claude opens only as needed.